**Security review question: what can the sandbox reach under each networking mode in Claude Managed Agents?**

There are two modes, set on the environment. With `limited`, the agent's `web_search` and `web_fetch` tools reach only the hosts named in `allowed_hosts`. Those hosts aren't reserved for the web tools: every host on the list is open to the sandbox as well, so count each one as sandbox-reachable in your review.

With `unrestricted`, full egress goes to the entire sandbox, which is broader than letting the two web tools roam. Keep secrets and sensitive files out of a sandbox that runs in that mode.